**Caching an agent transcript that contains tool calls with Claude**

An agent's transcript often includes tool calls and their results, and it can still be cached as it grows. The last user message is sent as a list of blocks, its text block is marked, and every subsequent request shifts the mark to whichever message is now last. In the Python SDK:

```python
messages = [
    {"role": "user", "content": "Can you search for information about Mars rovers?"},
    {"role": "assistant", "content": [{"type": "tool_use", "id": "tool_1",
        "name": "search_documents", "input": {"query": "Mars rovers"}}]},
    {"role": "user", "content": [{"type": "tool_result", "tool_use_id": "tool_1",
        "content": "Found 3 relevant documents"}]},
    {"role": "assistant", "content": [{"type": "text", "text": "I found 3 relevant documents."}]},
    {"role": "user", "content": [{"type": "text", "text": "Tell me about Perseverance.",
        "cache_control": {"type": "ephemeral"}}]},
]
```

That `cache_control` mark is the conversation history breakpoint of Messages API prompt caching.